`NO_PROXY` is one of two things to look at when a Claude Enterprise MCP tunnel client's `doctor` output has a `relay.anthropic.com` hostname without a `path` line that names the forward proxy. Remove any entry there that matches the hostname. The other is the forward proxy's address, which must be set for the tunnel client, under `tunnel.client.extraEnv` on Helm. With both corrected, apply the change to the stack and run `doctor`, the command that shows how the client connects to Anthropic, once more.